Keeping Claude Tag sessions in Slack on one chosen model starts at the top: an admin picks a specific model in the organization's **Model** row and doesn't leave it unset. That choice reaches each workspace and channel that hasn't overridden it. Where a channel and its workspace differ, the channel wins. To trace where a model came from, read the line beneath the setting, which gives the model and its originating scope. A workspace or channel that takes its parent's model displays **Inherit**.